**Was the Claude Science desktop app a hosted service running on Anthropic's servers? I'm trying to describe its architecture for our lab's records.**

No, describe it as client-side software. An organization installs the Claude Science desktop app and runs it on computers that the organization controls. Anthropic's part is providing the Claude models that the app calls. So there are two pieces: the app on your own machines, and the models on Anthropic's side. For your records, also note that the standalone app has closed: access ended on December 16, 2026 (January 8, 2027 for Enterprise), and Claude Science is now in Claude.